**Worked Example: A Manager's Planning Week with the Operations Plugin**

Suppose an operations manager has added the Operations plugin to Claude and is preparing for both a CRM migration and the coming quarter. The scenario is hypothetical, but the quoted prompts and skill descriptions come from the plugin's marketplace page.

**Monday: vendors.** With several proposals in hand, the manager uses the page's vendor management example: "Compare proposals from three vendors and summarize trade-offs".

**Tuesday: the change.** The change management example fits next: "Draft a change management plan for our CRM migration". Because this migration is a system change that needs approval, it matches a listed use of the change-request skill, which creates a change management request with impact analysis and a rollback plan. Preparing a change record for CAB (change advisory board) review is another listed use of that skill.

**Wednesday: risks.** The manager asks "what could go wrong", a trigger phrase for risk-assessment. That skill identifies, assesses, and mitigates operational risks, and "what are the risks", "risk assessment", and "risk register" are among its other triggers.

**Thursday: staffing.** The team feels overallocated and quarterly planning is near, both situations for which capacity-plan is intended. It plans resource capacity through workload analysis and utilization forecasting. The page's capacity planning prompt is "Analyze our current team utilization and forecast hiring needs for Q3".

**Friday: documentation.** The week closes with the process documentation example, "Document our end-to-end order fulfillment process with decision points and SLAs". SLAs are service level agreements.